**Keeping length limits in a TypeScript flashcard app**

A language-learning app defines its flashcards with Zod, including a cap on how long a hint may be. The developer learns that Claude's structured outputs, which hold a response to a JSON schema, don't support `maxLength`, and starts maintaining a second, stripped-down copy of the schema to send to the API.

The copy is unnecessary. Given a Zod schema, the Claude TypeScript SDK removes unsupported constraints from the schema it sends and validates them client-side. The Python SDK does the same for Pydantic models. The hint limit stays in the single Zod definition, and the check happens in the app's process.

This handling applies only to Zod schemas and Pydantic models. A raw schema placed in `output_config` reaches the API unchanged, so a developer who writes one by hand must leave out keywords such as `minimum` and `maxLength`.